# Timeline: A Pre-Launch Demo on Its Way into claude-code-playground

Among other things, the anthropics/claude-code-playground repository collects launch demos, which are demos shown at model launches, shared with their exact prompt and setup. The Anthropic DevRel team maintains it and is not accepting outside contributions yet. Suppose a team member built a demo before a launch and wants to add it as an entry. The README template sets the following path.

**Before the launch.** The demo exists, but it cannot land in the repository in this state. The template states: "Anything built before a launch must be re-run on the public model before it lands here."

**Once the model is public.** The author runs the demo again on the publicly available model. In the README's "How it was built" section, the Model item identifies that model by its public name.

**While writing the README.** A copy of `_template/README.md` goes into the entry's folder as README.md, and every section gets filled in. For "Run it", the author first writes the requirements: accounts, environment variables, and anything else needed that the Dependencies table does not cover. If the demo uses environment variables, a `.env.example` file accompanies them. Numbered steps come next:

```markdown
**Steps:**

1. ...
2. ...
```

**Before the pull request.** The template's comments are deleted, and the author works through PREFLIGHT.md.

**In the pull request.** Any dependency whose license is not permissive is flagged there.